**Q: What's the default Publishing policy for skills and plugins on Claude Enterprise? I want every submission reviewed.**

The default depends on your existing configuration. If your Enterprise organization hasn't chosen a **Publishing** setting, it starts as "Open" when Skill and plugin security scanning is on, or when the older **Share with organization** setting was already on. In all other cases it starts as "Requires review." An organization that already picked a setting keeps its choice.

With "Open" and scanning on, items are listed in the library once they pass the automatic scan, with no wait for owner approval. To review every submission, select "Requires review" in the "Policy" tab of Organization settings > Plugins & skills.